**Our logs show people leaving for Claude's approval screen and later reappearing in our dashboard with no callback ever hitting our redirect URI. Can we work out what happened to them?**

You can't. In Claude Platform OAuth linked billing (beta), three situations look identical from your side: the person closed the approval page, the `request_uri` had expired, or the `request_uri` had been used already. None of them produces a callback, so your app receives nothing to inspect, and no connection between the customer's Claude organization and your user profile is made.

The response is the same whichever one it was. Create a new pushed authorization request and send the person to approve again.